**Writing a test for our Claude Tag cleanup script. What comes back from a successful domain delete?**

You get a two-field confirmation, with a type and the ID of the removed entry:

```json
{
  "type": "bundle_domain_deleted",
  "bundle_domain_id": "apr_01Tk7mWb4XcQ9dF2yLs8Vn3e"
}
```

With the Python SDK, the ID is the `bundle_domain_id` attribute:

```python
client = anthropic.Anthropic()

deleted = client.beta.organization.claude_tag.bundles.domains.delete(
    "apr_01Tk7mWb4XcQ9dF2yLs8Vn3e",
    bundle_id="capp_011CZkZjLP1cWxj5EtMmdgbq",
)

assert deleted.bundle_domain_id == "apr_01Tk7mWb4XcQ9dF2yLs8Vn3e"
```

Be careful about what the script removes. Deleting a domain entry, allow or block, can widen Claude's network access, because the environment (Claude's sandbox) might permit requests that the entry was stopping. This API is in beta and open to Claude Enterprise organizations only.